**What must be ready before a listing is marked Auto-connect**

A Claude connector whose directory listing isn't Verified won't be marked by Anthropic as supporting automatic connection. The developer also has preparation to finish first: publishing the listing and the setup documentation, giving customer administrators a way to set trusted issuers in admin settings, and passing all the pre-launch cases for every kind of assertion (the signed JWT that Claude presents) the server accepts. With those confirmed, the developer declares support for Enterprise Managed Auth, the Team and Enterprise plan feature that the directory labels **Auto-connect**.